An assistant message's `content` array, in a Claude Messages API response that uses the beta advisor tool, can interleave four blocks. The executor model writes `text`, emits a `server_tool_use` block named `advisor`, receives the advisor model's guidance in an `advisor_tool_result` whose `tool_use_id` repeats the call's `id`, and resumes with more `text`. The plaintext advice here comes from a Claude Opus 4.8 advisor:

```json
[
  {"type": "text", "text": "Let me consult the advisor on this."},
  {"type": "server_tool_use", "id": "srvtoolu_abc123", "name": "advisor", "input": {}},
  {
    "type": "advisor_tool_result",
    "tool_use_id": "srvtoolu_abc123",
    "content": {"type": "advisor_result", "text": "Use a channel-based coordination pattern..."}
  },
  {"type": "text", "text": "Here's the implementation..."}
]
```